**Decision Guide: Which Open Question Does Your MCP Annotation Idea Belong To?**

You have an idea about tool annotations in the Model Context Protocol (MCP), the hints (`readOnlyHint`, `destructiveHint`, `idempotentHint`, `openWorldHint`) that describe a tool. The MCP Tool Annotations Interest Group has open questions that cover most such ideas. Match yours below.

| Your idea | The open question it fits |
| - | - |
| A hint whose value differs between calls to the same tool | Whether runtime annotations, those that change between invocations, should join the protocol |
| A new fixed hint alongside the existing four | Whether further static annotations merit standardization, and which ones serve both server and client authors |
| An annotation on what a tool returns | Whether tool response annotations should be added to MCP |
| A hint meant to inform approval by a person, or a trust or security decision | How annotations should interact with trust, security and human-in-the-loop requirements |

For a new static hint, prepare to show value on both sides, because the question asks specifically which annotations benefit server authors and client authors together.

Some ideas fall outside the group's scope. Changes to tool discovery, invocation or lifecycle that have nothing to do with annotations are excluded. Resource-level annotation work is tracked separately unless it directly intersects with tool annotation design.

A match in the table means the topic is under discussion, not that it is decided. The group recommends, and the SEP process makes specification changes.